**Knowing when the trial runner is done**

Ibrahim has updated Claude Code on his trial machine, removed the old variables and edited his wrapper script. He wants to close the ticket and move on to the other machines. The work prepares a Claude Code self-hosted runner (public beta on Team and Enterprise plans) for auto mode's checks moving to the server, due before February 16, 2027.

The last step is to restart the runner when it's idle and confirm that server-side checks are on. For on-demand runners, he would start a new session on a newly started runner instead of restarting.

A passing result has a blind spot: it won't show whether he missed copying connection settings, such as proxy, certificate or cloud provider settings, from repositories to the runner. He verifies that separately. If the runner logs `Claude Code started without`, he follows the advice in that message.